**Q: I'm trying to picture how a company serving finance and law firms would put a Claude model to work. Was there an early example?**

Hebbia was one. In its May 30, 2024 announcement of tool use, which lets Claude interact with external tools and APIs, Anthropic described Hebbia as building the AI knowledge worker for leading financial and legal services firms. Hebbia used Claude 3 Haiku to help power several complex, multi-step customer workflows. Product Manager Divya Mehta named three jobs: "We leverage Claude 3 Haiku for generating live suggestions, automating prompt writing, and extracting key metadata from long documents." Mehta also credited Claude 3 Haiku's tool use feature with helping the platform generate reliable suggestions and prompts in real time.